**Handling `workspace_changed_concurrently` in the Claude API**

The `workspace_changed_concurrently` error (HTTP 409) from the Claude API's beta Workspaces endpoints refuses the change to the setting named in `field`, because another request changed the Workspace. Its `message` says which of the request's other changes are in place. A caller who still wants the refused change should read the Workspace and then send the request again. Reading a Workspace is done with Get Workspace:

```
GET /v1/organizations/workspaces/{workspace_id}
```